Right after a prompt edit, a Python developer's report parser starts failing on every Claude response. Her edit asked for a supporting quote in `<source>` tags ahead of the JSON answer, with `<source>none</source>` and then `null` when no supporting sentence exists. The quote is the cause. Because it now comes first in the response, the whole text is no longer valid JSON, and `json.loads` on it fails. Claude Academy's Introduction to Evals course handles this by parsing only what follows the closing `</source>` tag:

```python
answer = json.loads(text.split("</source>")[-1])
```

Here `text` is the full response text. The split cuts it at the closing tag, and `[-1]` keeps the last piece, which holds the JSON answer. She keeps the quote-first prompt and changes this one line.